**I expected adding a credential to a vault to need `vaults.create` and removing one to need `vaults.delete`. Is that how Claude Models on Google Cloud (Anthropic managed) works?**

It isn't. Those two Google Cloud IAM permissions apply to the vault itself. Creating, changing or deleting a credential inside a vault is authorized by `vaults.update`:

```
POST   /v1/vaults/{vault_id}/credentials
POST   /v1/vaults/{vault_id}/credentials/{credential_id}
DELETE /v1/vaults/{vault_id}/credentials/{credential_id}
```

Archiving a credential with `POST /v1/vaults/{vault_id}/credentials/{credential_id}/archive` needs `vaults.archive`. Reading one with `GET /v1/vaults/{vault_id}/credentials/{credential_id}` needs `vaults.get`. The roles `roles/claude.user` and `roles/claude.admin` include all three of these permissions, whereas `roles/claude.viewer` has only `vaults.get` among them.